To tell whether an app on the Claude API has been broken by the Claude Sonnet 4.5 retirement, check which model ID (the string naming the model) its requests send. Per the Claude changelog of Nov 30, 2026, both the longer ID and the shorter one now produce errors, so swapping one for the other does not help, and the app will not work until it is changed. The affected IDs are:

```
claude-sonnet-4-5
claude-sonnet-4-5-20250929
```